Chaining `validate()` onto a call in the Anthropic Java SDK confirms at once that the entire response is well-typed. On a Messages request, the result is still a `Message`. Without this step or a response validation setting, the SDK lets a type mismatch pass and throws `AnthropicInvalidDataException` only once the affected property is accessed directly. Here `client` is an `AnthropicClient` and `params` is a `MessageCreateParams`.

```java
import com.anthropic.models.messages.Message;

Message message = client.messages().create(params).validate();
```